In the monorepo behind a Claude-powered moving-quote estimator, all tooling output belongs under a `tools/` folder. The developer starting an improvement loop plans two adjustments: put the loop's files there, and rename `baseline/` to `round0/` so folders sort nicely.

Only the first adjustment is safe. For a fresh start, the eval hill-climbing loop for Claude apps (`/claude-api hillclimb`) suggests `.claude/hillclimb/<flow>/` as its working directory, but that directory can sit wherever suits the repository. What lies inside it is different. The report generator reads the tree directly, so file names and field names are an exact contract. He keeps them as given:

```
tools/quote-flow/
  _state.json
  metrics.md
  narrative.md
  baseline/
    results.jsonl
    summary.json
    traces/
  v1/
```

The same rule covers the fields within those files, such as `train_ids` and `test_ids` in `_state.json`.